**Q: I'm new to the Anthropic Terraform provider. How do I get a list of what's saved in one of my memory stores, and what do I have to pass in?**

Use the `anthropic_beta_memories` data source, which lists the memories held in a memory store. It has a single required argument, `memory_store_id`, a string holding the ID of the store you want to list from. Store IDs have the form `memstore_...`.

```hcl
data "anthropic_beta_memories" "example" {
  memory_store_id = "memstore_..."
}
```

The provider's official source address is `anthropics/anthropic`. It is in public beta, so there may be breaking changes that require updates to your configuration.